**Anatomy of a Project Artifact status page**

Project Artifact is a plugin in the Claude plugin marketplace that generates a polished, tabbed status page for a project. It publishes the page through the built-in Artifact tool as a claude.ai artifact, which is a page hosted on claude.ai. A new page is private by default, and the user can share it with teammates from the claude.ai viewer.

The plugin's listing calls the layout opinionated. Three parts form its core: an overview that states the project's success criteria, a view of the workstream sequence, and a persistent "next steps" strip. Other material is optional. Background, plan, risks and open questions, and decisions/FAQ can each have a tab, but the plugin includes one only when there is substantive content for it. Two projects may therefore end up with different sets of tabs.

Progress is shown with status pills, which are small labels meant to be read at a glance. There are four of them: done, now, next, and warn.

Technically, the result is a self-contained HTML page. All styles are embedded inline, and the page has no external dependencies. It is fully responsive, meaning that the layout adapts to the size of the screen, and it supports both light mode and dark mode.